**After we switched to Claude Tag, code work requested in Slack channels isn't under my name anymore. Did my account link break?**

This is part of the switch and doesn't point to a broken link. With Claude Tag, code work in Slack channels is authored by the Claude GitHub App rather than as the user who requested it. The earlier Claude in Slack acted as each person through their linked claude.ai account. That link is kept, and it now powers your direct messages.

GitHub repositories and other connections don't carry over from individual linked accounts. Until an admin configures GitHub access for Claude Tag, code requests in a switched channel have nothing to clone.